# How to work with a message batch in the Anthropic TypeScript SDK

All six batch methods of the Anthropic TypeScript SDK are on `client.messages.batches`, where `client` is the SDK client. Four of them address an existing batch and take its ID, `messageBatchID`, before the parameters object.

1. **Create the batch.** Use `create`, which posts to /v1/messages/batches. The response is a `MessageBatch`, the type that describes a batch.
2. **Look it up again.** To read one batch, call `retrieve` with its ID. That is a GET on /v1/messages/batches/{message_batch_id}, and it also returns a `MessageBatch`. To see several batches, call `list`, a GET on /v1/messages/batches that returns a `MessageBatchesPage`.
3. **Fetch the results.** The results have their own method and path. `results` sends GET /v1/messages/batches/{message_batch_id}/results and is typed as `MessageBatchIndividualResponse`.
4. **Cancel or delete.** These are two separate operations. `cancel` is a POST to the `/cancel` subpath and hands back a `MessageBatch`. `delete` uses the DELETE verb on the batch's own path and hands back a `DeletedMessageBatch`.

```ts
client.messages.batches.create({ ...params });
// POST /v1/messages/batches -> MessageBatch

client.messages.batches.retrieve(messageBatchID, { ...params });
// GET /v1/messages/batches/{message_batch_id} -> MessageBatch

client.messages.batches.list({ ...params });
// GET /v1/messages/batches -> MessageBatchesPage

client.messages.batches.results(messageBatchID, { ...params });
// GET /v1/messages/batches/{message_batch_id}/results
//   -> MessageBatchIndividualResponse

client.messages.batches.cancel(messageBatchID, { ...params });
// POST /v1/messages/batches/{message_batch_id}/cancel -> MessageBatch

client.messages.batches.delete(messageBatchID, { ...params });
// DELETE /v1/messages/batches/{message_batch_id} -> DeletedMessageBatch
```

When annotating variables, note that `create`, `retrieve` and `cancel` share the `MessageBatch` type, while `list`, `results` and `delete` each have a type of their own.